`--on-work <script>` is a flag of `ant beta:worker poll`, the `ant` CLI worker for Claude Managed Agents self-hosted sandboxes. It runs your script for each work item, which suits starting a fresh container per session. The container's entrypoint is `ant beta:worker run --workdir <dir>`, unless the session needs memory stores, in which case the SDK worker takes that role.

```sh
# on the host
ant beta:worker poll --on-work <script>
# container entrypoint
ant beta:worker run --workdir <dir>
```